**`daemon_version_mismatch` in `mcpdo`**

`daemon_version_mismatch` means that `mcpdo` refused a daemon from another release of the `@modelcontextprotocol/inspector` package. `mcpdo` is the package's experimental Model Context Protocol (MCP) connection client, and the daemon, `mcpdod`, is the background process that holds its connections. After an upgrade, stop the old daemon, and the next `mcpdo` command starts a fresh one.

```bash
mcpdo daemon stop
```